**`left_click_drag` in the Claude Messages API browser toolset**

`left_click_drag` is a browser tool in the Claude Messages API that carries out a whole drag in one call: it presses at `from`, drags to `target` and releases. Its input type is `BrowserLeftClickDragInput`. Both `from` and `target` must be coordinate targets of type `BrowserCoordinateTarget`, meaning points in the browser viewport given as `x` and `y` pixels. An element reference cannot stand in for either endpoint.

```json
{
  "from": { "type": "coordinate", "x": 120, "y": 300 },
  "target": { "type": "coordinate", "x": 480, "y": 300 }
}
```